Two restaurant brands under one hospitality group share a Compliance Access Key that reads both of their Claude Enterprise organizations. A developer asks for the cloud sessions of a menu-redesign project, sends only the project ID, and gets a 400.

On the Compliance API remote session list, a request filtered by `project_ids[]` must cover exactly one organization. Since this key reads several, the developer passes the project's `organization_uuid` as the only `organization_ids[]` value:

```bash
curl --fail-with-body -sS -G \
  "https://api.anthropic.com/v1/compliance/apps/sessions/remote" \
  -H "x-api-key: $ANTHROPIC_COMPLIANCE_ACCESS_KEY" \
  -H "anthropic-version: 2026-10-21" \
  --data-urlencode "organization_ids[]=91012d09-e48b-438e-a489-1bebfd8fa6f9" \
  --data-urlencode "project_ids[]=chan_01Hq7ZkXw3Tn5vB8mRc2LdPy"
```

Both IDs here are examples to replace. The key needs the `read:compliance_user_data` scope, and the filter accepts only projects in the new projects experience, whose IDs come from List projects with `is_coordinated` set to `true`.